# Troubleshooting: analysis cells in the Claude Science desktop app on Windows

These entries cover the standalone Claude Science desktop app for Windows, whose access ended on December 16, 2026 (January 8, 2027 for Enterprise). Claude Science is now in Claude.

**Background.** On Windows, analysis code runs under the member's account in a Windows AppContainer, which is the app isolation built into the operating system. The app includes its own sandbox launcher to start these processes, so a PC without WSL or Hyper-V isn't missing anything that the sandbox uses.

**Symptom: Python and R cells work, but Command Prompt scripts or git won't run in a cell.**
Check whether administrator approval was given. Windows asks for it once, and it is optional. The approval is what lets Command Prompt scripts and git run inside cells and lets PowerShell cells change folders. Python and R cells don't depend on it.

**Symptom: an error message names a folder.**
Security software may be holding the sandbox launcher, or it may have quarantined files in an analysis environment. In either case Claude Science puts the affected folder in its error message. Use that folder to add an exclusion in the security software.

**Symptom: a signature rule stops matching a newer version of the app.**
Look at what the rule allows. Claude Science for Windows is signed by Anthropic, PBC, and a renewed certificate carries a new thumbprint, so a rule tied to one exact certificate doesn't cover versions signed with its replacement. Change the rule to allow the publisher, Anthropic, PBC.